**Edit (Claude Code Desktop scheduled tasks)**

**Edit** on the detail page of a local scheduled task in Claude Code Desktop changes an existing task. It covers the instructions, meaning what Claude should do on each run, along with the schedule, the folder the task runs in, and other settings. The detail page opens when you click a task in the list behind **Scheduled** in the **Code** tab's sidebar, an entry that reads **Routines** in apps showing the feature's earlier name.